Amara works in product marketing and sometimes helps engineers in a terminal. She has been piecing together a setup for her role one part at a time, and she dreads rebuilding it for each place she uses Claude.

A plugin does this job. In Claude Cowork, available on paid plans, plugins customize how Claude works for your role, team, and company. Each plugin bundles three kinds of components into a single package: skills, connectors, and sub-agents.

When Amara adds a plugin, it is saved to her Claude account. That means the same plugin works in chat and in Claude Code as well as in Cowork, so she adds it once and has it available whether she is drafting launch copy in a conversation or working in Claude Code.